**LLM Integration example in the Zoom plugin's team-chat skill**

LLM Integration is an example document in the team-chat skill of the partner-built Zoom plugin, a Claude plugin kept in the GitHub repository anthropics/knowledge-work-plugins. Its file is `partner-built/zoom-plugin/skills/team-chat/examples/llm-integration.md`. The example describes using an LLM (large language model) to interpret user intent from messages in Zoom Team Chat. Once the intent is known, the integration either calls Zoom APIs or responds with rich message cards. For implementation, the example points to a Chatbot Setup document, `chatbot-setup.md`.